Claude Fable 5.1 and 5, Claude Mythos 5.1 and 5, Claude Opus 5.5, 5, 4.8, and 4.7, Claude Sonnet 5.5 and 5, and Claude Haiku 5.5 form a group of eleven models that offer adaptive thinking (Claude's per-request decision about whether and how long to reason) via the Messages API on one platform. That platform is Amazon Bedrock, as distinct from the bedrock-runtime listing, which covers different models.